**`s3:if-none-match` in the EFS review role's policy**

`s3:if-none-match` appears in one statement of the review role's policy in the Amazon S3 Terraform file for Enterprise Frontier Safeguards (EFS): `ReviewCreatesSummariesAndNotices`, which allows `s3:PutObject` on `review-summaries/*` and `review-notices/*`.

```hcl
Condition = {
  StringEquals = {
    "s3:x-amz-server-side-encryption"                = "aws:kms"
    "s3:x-amz-server-side-encryption-aws-kms-key-id" = aws_kms_key.retention.arn
  }
  Null            = { "s3:if-none-match" = "false" }
  StringNotEquals = { "aws:SourceIdentity" = "anthropic-efs-review-removal" }
}
```

Requiring `If-None-Match` limits the role to creating new objects there, encrypted by SSE-KMS with the bucket's key, and the removal identity is excluded. Writes to `review-cases/*` carry no such `If-None-Match` rule. Customers run the **Connect storage** dialog box's file, not this review copy.